The sourcing guide of the lead-finder skill, in Anthropic's Small Business plugin, tells Claude how to search when Apollo is connected: filter on the dimensions of the customer profile, then pull contacts and signals in the same pass. It lists six useful filters in rough order of value for this segment. Industry and sub-industry come first, followed by employee count band, location radius from the owner, technologies in use where that indicates fit, recent hiring activity, and funding or ownership change.